**Q: Can I include the opening messages when I create a Managed Agents session on Amazon Bedrock? How many, and which kinds of event?**

Yes, through the optional `initial_events` parameter of `POST /anthropic/v1/sessions`, the Create Session endpoint of Claude Managed Agents on Amazon Bedrock (beta API). It supports only `user.message` events, up to 50 of them, and they are processed in order. Null is treated as absent. Each event's `content` is an array of `text`, `image` or `document` blocks.

```json
{
  "agent": "<agent ID>",
  "environment_id": "<sandbox ARN>",
  "initial_events": [
    {
      "type": "user.message",
      "content": [{"type": "text", "text": "List the files in the sandbox."}]
    }
  ]
}
```

The `text` value needs at least one character, and images and documents must be sent inline, not by URL or file ID.